# Workload Identity Federation in Claude Code Action

Workload Identity Federation, abbreviated WIF, is a way for Claude Code Action to reach the Claude API without a stored API key. The action takes the OIDC token that GitHub Actions issues to the running workflow and trades it for an Anthropic access token with a short lifetime. Because of this exchange, nobody has to create an `ANTHROPIC_API_KEY` secret, keep it or rotate it.

The exchange depends on three objects that are configured once in the Claude Console, under Settings → Workload identity, by someone with admin access to the Anthropic organization.

The first is the **issuer**. For GitHub Actions it is registered with the issuer URL `https://token.actions.githubusercontent.com` and the JWKS source `discovery`.

The second is the **service account**, created under Settings → Service accounts and added to the workspace in which it should act. Its ID has the form `svac_...`.

The third is the **federation rule**, whose ID has the form `fdrl_...`. The rule targets the service account and is matched to the OIDC claims of the repository. One example of such a match is a subject prefix of `repo:your-org/your-repo:`.

A rule can also state which audience it expects in the token. By default, Claude Code Action requests the GitHub OIDC token with the audience `https://api.anthropic.com`. The rule's expected audience should therefore be set to that value, or the audience should be left unmatched. The action's `anthropic_oidc_audience` input is meant only for a rule that expects a different audience.